Data retention period is the setting where Claude Platform users can confirm that zero data retention (ZDR) is applied to their account. The path to it is Settings > Privacy Controls > Data retention period. ZDR is the arrangement, subject to Anthropic's approval and applied per organization, under which Anthropic does not store inputs or outputs except where needed to comply with law or combat misuse or harm.